Creating an incident, retrieving one, and adding activity to one each have a matching tool name: `create_incident`, `get_incident`, and `add_activity_to_incident`. For on-call questions, such as the current on-call users or a shift, the names are `get_current_oncall_users` and `get_oncall_shift`. Claude gets these five tools from the Grafana Cloud plugin, which is listed in the Claude marketplace.